**Long `bash` output and long MCP output are treated alike**

A `bash` command that prints 120,000 characters and an MCP (Model Context Protocol) tool that returns 120,000 characters meet the same handling in Claude Managed Agents: both results go to a file in the sandbox, and the agent sees a truncated preview plus the path. To predict whether this will happen, compare the output's character count with 100,000; a token count is the wrong measure. The rule at work is the large-tool-output offload threshold, which applies to MCP tools and built-in agent tools alike.